Looking for a spreadsheet that a self-hosted agent just built? Check the sandbox itself, starting with the working directory, because that is where such files typically land. With Claude Managed Agents (beta) in a self-hosted environment, nothing tells the agent to gather its results, and the worker never uploads them. The copy-your-deliverables instruction is part of the system prompt only on Anthropic's cloud sandboxes, where its target is `/mnt/session/outputs`, a directory that self-hosted sandboxes lack.